**Q: Can we push a service account key to our laptops rather than have everyone sign in to Google? This is for Claude Desktop on 3P on Claude Models on Google Cloud (Anthropic managed).**

Yes, that is the credentials file method. Place a Google credentials JSON file, such as a service account key, on each device, and make sure it sits at the same absolute path everywhere. In the app's configuration window, choose **Cloud vendor profile** as the **Credential kind** and type that absolute path into **GCP credentials file path**.

Weigh the risk before you roll it out. A service account key is a long-lived secret, and whoever is able to read the file on a device can act as that service account.